Each question sent to a climbing gym's route-setting helper drags along the same 20,000-token handbook, and the developer notices she pays about $0.08 for it every time at Claude Opus 5.5's base input price of $4 per million tokens (MTok).

Prompt caching fits this repeated text: it is written to a cache, then read back cheaply. On Claude Opus 5.5 the rates and her handbook's costs are:

| Operation | Rate | 20,000 tokens |
| :-- | :-- | :-- |
| 5-minute cache write | $5 / MTok | $0.10 |
| 1-hour cache write | $8 / MTok | $0.16 |
| Cache read | $0.20 / MTok | $0.004 |

Writes cost more than ordinary input, while reads cost far less. The minimum cacheable prompt length on Claude Opus 5.5 is 512 tokens, which the handbook clears easily; a two-line instruction would not.